Lena is the Claude admin for a publishing company. The editorial lead has sent her an Asana token from a seat created for Claude, with the note "please hook this up," and Lena isn't sure which screen takes it.

The token belongs in the Asana connector for Claude Tag, which an admin adds like this:

1. Go to **Organization settings > Claude Tag > Claude's connectors**.
2. Click **Add** and select **Asana**.
3. Fill in the connect form: paste the token into **Claude's personal access token**; **Allowed websites** is preset to `app.asana.com`.
4. If the form offers to include the Asana plugin, leave that box selected.
5. Click **Connect** to save the connector.

Lena should decide on reach before step 5. The first credential added for a service from this tab is on in every workspace and channel as soon as it is saved.